`api-docs-writer` is the identifier of the documentation example in the plugin-dev plugin's AI-Assisted Agent Generation Template (anthropics/claude-plugins-official). It results from a request for an agent that writes and updates API documentation by analyzing code. The resulting agent file has a trigger description written in prose style, and its body includes a "When to invoke" part with two scenarios: proactive doc generation after new API surface, and explicit doc requests.